How do you see every available model when the Claude API delivers lists in pages? In the Anthropic Rust SDK, currently in beta, list methods hand back one page at a time, so a plain list call may cover only part of the results. You don't have to fetch the later pages yourself, because the SDK can do it while you iterate. The method for that is `auto_pager()`:

```rust
let mut models = client.models().list(ModelListParams::new()).auto_pager();
while let Some(model) = models.try_next().await? {
    println!("{}", model.id);
}
```

The `while let` loop ends once `try_next()` has no more items to give.